**Terraform or the API: who handles what for an Anthropic organization webhook**

The Anthropic Terraform provider, in public beta, includes `anthropic_beta_organization_webhook`, a data source for a webhook endpoint belonging to an Anthropic organization. Some parts of working with that endpoint happen in Terraform, and others need direct API calls.

| Concern | In Terraform | Through the API |
|---|---|---|
| Delivery status | `state` reports "enabled" or "disabled", but Terraform never changes it | Disable the endpoint, or enable it again after the API disables it |
| Signing secret | Not an attribute, so it is not stored | Regenerate it after the endpoint is created, then store the returned value |
| Replacement | Produces a new endpoint with a new secret | Regenerate the secret again |

The secret is regenerated with this call, using the resource's `id`:

```
POST /v1/organizations/webhooks/{webhook_endpoint_id}/regenerate_signing_secret
```

Terraform can report why an endpoint stopped, even though it does not switch the endpoint back on. The read-only `disabled_reason` attribute gives Anthropic's reason for disabling the endpoint automatically. It holds an empty string in two cases: when the endpoint is enabled, and when the user was the one who disabled it.

The `anthropic-beta` request header is configured on the Terraform side. The data source always includes `webhooks-2026-10-07` in that header, and the provider's `betas` are sent as well. An optional argument on the data source, also called `betas` and typed as a List of String, supplies values in addition to those.